**Q: We moved to `text_editor_20250124` and `bash_20250124` back in 2025 and I can't recall noticing anything new. What was the point of those versions?**

The point was independence from computer use. Anthropic released both on February 24, 2025 as updated tool versions that decoupled Claude's text editor and bash tools from the computer use system prompt.

Your memory is accurate on features: each had the same functionality as its previous version, so there were no new capabilities to spot. The difference was that `bash_20250124` and `text_editor_20250124` stood on their own, apart from computer use, and neither required a beta header. The new command options in that release went to the computer use tool, `computer_20250124`.